**The calculator tool's `expression` parameter**

`expression` is the single required parameter, of type string, in the calculator tool defined by the Claude Cookbook recipe "Using a calculator tool with Claude" (April 3, 2024, Python SDK). It holds the arithmetic to evaluate:

```python
"input_schema": {
    "type": "object",
    "properties": {
        "expression": {
            "type": "string",
            "description": "The mathematical expression to evaluate (e.g., '2 + 3 * 4').",
        }
    },
    "required": ["expression"],
}
```

Claude fills it in from the user's wording. In the recorded run of the recipe, whose code selects `claude-opus-4-1`, "What is 15910385 divided by 193053?" became `{'expression': '15910385 / 193053'}`, with "divided by" rewritten as the `/` operator.